**`user_profile_not_billable`: the one cause that relinking fixes**

For `403 user_profile_not_billable` in Claude Platform OAuth linked billing (beta), linking the same organization again can fix a single cause. Operator-only authentication is turned off, so only the customer's own access token can bill them. Relink when you hold no refresh token or the refresh returns `invalid_grant`. A new link does nothing for a wrong credential on the Claude API request, for a customer organization that is ineligible or has no billing set up, or for a cause that only Anthropic can see.